# Decision guide: where should a Claude Code subagent live?

Claude Code loads subagents, which are specialized assistants with their own context window, from five places. Pick one by asking who needs the subagent and for how long.

**It is tied to one codebase.** Put it in the project's `.claude/agents/` directory and commit it, so the whole team can use and refine it.

**It is your own helper for everything you work on.** Save it in `~/.claude/agents/`, which makes it available in all your projects. If it later turns out to suit just one project, move the file to that project's `.claude/agents/`.

**You are testing an idea or writing an automation script.** Pass the definition as JSON with `claude --agents` at launch. It lasts for that session and is never written to disk, and a single call can hold several subagents.

**It already exists in another directory.** Adding that directory with `--add-dir` or `/add-dir` loads its `.claude/agents/` folder next to your project subagents. For cross-project sharing without `--add-dir`, use `~/.claude/agents/` or a plugin.

**The whole organization needs it.** Deploy it through managed settings.

If two locations define the same name, Claude Code uses the higher-priority one:

| Priority | Location | Scope |
| :- | :- | :- |
| 1 (highest) | Managed settings | Organization-wide |
| 2 | `--agents` CLI flag | Current session |
| 3 | `.claude/agents/` | Current project |
| 4 | `~/.claude/agents/` | All your projects |
| 5 (lowest) | Plugin's `agents/` directory | Where the plugin is enabled |

A `code-reviewer` passed with `--agents` therefore replaces a project or personal `code-reviewer` for that session, but it gives way to one from managed settings.